Why would Claude start chiming in on a film festival's programming channel when the provisioning script had made it wait for @-mentions? The festival's developer checks the script's logs and finds no later write.

The explanation lies in who can change the reply mode, the Claude Tag setting for how Claude takes part in a Slack channel. The Claude Tag API (beta, Claude Enterprise organizations only) writes it as `reply_mode`, but people change it too. A mode that a person chooses in Slack or in claude.ai, where the setting is called **How Claude participates**, replaces the stored one. This holds even in Claude Tag read-only mode.

The script's own record of what it wrote can therefore be out of date. The developer reads the channel with a `GET` request to see the stored mode, and stores `{"type": "mention_only"}` again if the festival still wants it.